**Aggregation and distinct-value tools for finance data in Claude**

For aggregations over finance data, a tool whose name begins with `start_` is matched by a result tool: `start_aggregation_by_alias` pairs with `get_aggregation_result_by_alias`, and `start_aggregation_by_id` with `get_aggregation_result_by_id`. Distinct values follow the same layout, with `start_distinct_values_by_alias` and `get_distinct_values_result_by_alias` in the alias form, and `start_distinct_values_by_id` and `get_distinct_values_result_by_id` in the ID form. These eight tools belong to the Datarails FinanceOS connector on Claude's plugin marketplace, which links Claude to a company's consolidated financial data.